**During a tool run I have two things to tell Claude: the user wrote "skip the slow tests", and my backend changed the target branch. Same place for both?**

Split them by author. The user's words go in the user message that returns the results, as a text block after the last `tool_result`, added before you send it:

```json
{
  "role": "user",
  "content": [
    { "type": "tool_result", "tool_use_id": "toolu_01", "content": "2 failed, 48 passed" },
    { "type": "text", "text": "skip the slow tests" }
  ]
}
```

The branch value comes from you, the operator, so it can go in a system message instead. Don't route the user's words there: after tool results, Claude Sonnet 5.5 and Claude Haiku 5.5 can ignore them as a prompt injection. If the turn used programmatic tool calling or has a server tool still without a result, hold the text for the next user message.